A developer writing a command-line homework checker in Python wants a first working request in which Claude can look at a student's broken script without the code being pasted into the prompt.

The text editor tool on Claude Platform fits, because it lets Claude ask for files and edit them. This Python SDK call enables it with `claude-opus-5-6`:

```python
client = anthropic.Anthropic()

response = client.messages.create(
    model="claude-opus-5-6",
    max_tokens=1024,
    tools=[
        {
            "type": "text_editor_20250728",
            "name": "str_replace_based_edit_tool",
            "max_characters": 10000,
        }
    ],
    messages=[
        {
            "role": "user",
            "content": "There's a syntax error in my primes.py file. Can you help me fix it?",
        }
    ],
)

print(response)
```

`max_characters` is optional, controls truncation when viewing large files, and needs `text_editor_20250728` or later. When the response holds a `tool_use` block with a `view` command, the checker reads the file and returns its contents in a `tool_result` block.